`output_dtype` and `output_dimension` shrink Voyage AI embeddings in different ways. `output_dtype` controls quantization, converting each value to a lower-precision format such as an 8-bit integer, and it works only on supported models. `output_dimension` reduces how many dimensions the API returns, as in `output_dimension=256`, and it applies to models that support multiple output dimensions, such as `voyage-code-4`. One parameter changes the precision of the values, and the other changes their count.